**Q: `thinking.disabled.budget_tokens: Extra inputs are not permitted`. I figured a leftover budget would just be ignored once thinking was off. No?**

It isn't ignored. The Claude API treats it as a 400 `invalid_request_error`. The message follows the pattern `thinking.{type}.{field}: Extra inputs are not permitted`, so yours says the type was `"disabled"` and the offending field was `budget_tokens`. You'd see the same error for `display` or `block_binding`, and for type `"between_tools"`, the value that Claude Sonnet 5.5 uses to turn thinking off.

Delete the extra key and send `type` with nothing beside it:

```json
{"thinking": {"type": "disabled"}}
```

Check for all three fields while you're there, since any one of them causes the rejection.